A developer runs a writing app with many end users on top of Claude. She wants to be notified when enforcement affects one of them, and to list the affected people without checking records one at a time.

User Profiles is the feature involved, and three releases of the Anthropic C# SDK matter. Version 12.59.0 (2026-10-20) made User Profiles generally available. Version 12.60.0, released the same day, added organization webhook endpoints and user profile enforcement events. A webhook endpoint is an address that receives event notifications. Version 13.1.0 (2026-10-21) added enforcement status, actions and a filter to user profiles. For notifications she needs 12.60.0, and for the filtered list she needs 13.1.0, which comes after the breaking change in 13.0.0.